**How do I roll over a compacted message thread when I use async tools?**

*Normally I start a new thread from the summary. Does anything change with async tools?*

Add a check. On a Claude API message thread with threshold compaction (beta), after confirming that the `compaction` block has a summary, scan your own record of all messages sent on the thread, including the request that hit the trigger. Look for any call whose newest `tool_result` shows `status: "running"`. If there is one, postpone the new thread. Send the full conversation without `thread`, keep the `compact_20260112` edit, and place the block after the earlier messages. Carry on that way until a later block has a summary with no call running at it, then create the new thread from that block.